**Testing a Discounted Cash Flow Model in the initiating-coverage Skill**

A discounted cash flow (DCF) model values a company by discounting its projected cash flows at the weighted average cost of capital (WACC). In the anthropics/financial-services repository, the equity-research plugin's initiating-coverage skill gives Claude a set of DCF quality checks for Task 3, Valuation Analysis.

Several checks concern the mechanics. WACC has to be properly calculated, with its components documented. Unlevered free cash flow must be properly built up from EBIT (earnings before interest and taxes). The bridge from enterprise value to equity value must be correct, and the share count must be diluted shares, not basic shares.

Another check concerns terminal value, the part of the valuation that covers the years beyond the explicit forecast. The quality checklist wants it under 70% of total enterprise value. A separate sanity check asks whether it falls below 60-70%, and it notes that a figure above 70% may mean the projections are not long enough.

The discount rate is also tested for reasonableness. Typical companies are expected to land between 8% and 14%. For tech or high-growth companies the range is 10-14%, and for mature or stable companies it is 7-10%.

Sensitivity analysis shows how the result moves when inputs change. Task 3 says it should cover realistic ranges, which it defines as ±200-300 basis points for WACC and ±100 basis points for terminal growth (100 basis points equal one percentage point). The task's success criteria call for 2-way sensitivity tables as part of a comprehensive DCF sensitivity analysis.